tres-onboarding, a skill in the TRES Finance plugin for Claude Code, takes a new entity, customer or account through eight steps in a set order. It begins with (1) uploading wallets and (2) data collection, which TRES calls a commit. It continues with (3) validating balances, (4) reconciliation and (5) cost basis. It ends with (6) exporting unidentified addresses, (7) importing contacts and (8) rollup rules.